If a Claude Code hook meant for `git push` runs on an unrelated command like `echo $(date)`, look at the shape of the pattern in the handler's `if` field. Any Bash command that includes `$()`, backticks or a `$VAR` reference triggers the hook regardless when the pattern goes beyond the command name. `Bash(git push *)` names a command plus more, so it falls under this rule. `Bash(git *)` names only the command, which is why it skips `echo $(date)`.